`api_actor` and `admin_api_key_actor` are the two `actor.type` values needed to trace a compromised Admin API key in the Activity Feed of the Claude Compliance API. Each takes its own query, with matching done in your client.

| Calls traced | Query | Keep when |
| --- | --- | --- |
| Compliance API | `activity_types[]=compliance_api_accessed` | `api_actor`, matching `actor.api_key_id` |
| Admin API | Without that filter | `admin_api_key_actor`, matching `actor.admin_api_key_id` |

The two IDs of one key have different prefixes. Some Compliance API calls leave no activity.